The founder of a language school was weighing a spoken AI tutor and had two questions: how long would the connection work take, and would learners like the result? One company's account came from Ryan Trattner, CTO and Co-Founder of the learning platform StudyFetch, in Anthropic's May 30, 2024 announcement of tool use for the Claude 3 model family. Tool use lets Claude interact with external tools and APIs. Trattner said, "Claude with tool use is accurate and cost-effective, and now powers our live voice-enabled AI tutoring sessions." On timing, he said, "Within just a few days, we integrated tools into our platform." On reception, he reported, "Since implementing Claude with tool use, we've observed a 42% increase in positive human feedback." These were StudyFetch's own observations about its tutor, Spark.E.